A slash command that analyzes whichever company or product the user names needs a way to point to that name in its prompt. In the research-agent demo of Anthropic's anthropics/claude-agent-sdk-demos repository, the placeholder `$ARGUMENTS` stands for the user's input:

```markdown
Perform a comprehensive competitive analysis on: $ARGUMENTS
```

Above that line, the frontmatter (the header block at the top of the file) gives the expected input as `argument-hint: "<company or product name>"` and states the purpose as `description: Perform competitive analysis on companies or products`. The file that begins this way is `competitive-analysis.md`.